**Pretty sure ultrareview only takes branch names as a base. Any way to review just what changed since a release tag?**

Branch names aren't the only option. Ultrareview, the research-preview multi-agent cloud review in Claude Code, also accepts a commit id or a tag as the base argument to `/code-review ultra`. For example, if your repository has a tag named `v1.4.0`:

```text
/code-review ultra v1.4.0
```

The review then covers the changes on your branch since that commit. A commit id goes in the same position and works the same way, which lets you pick the exact starting point of the review. With no argument at all, the base is the default branch.